**Worked example: a software company with two organizations and two products**

A software company wants Enterprise Frontier Safeguards (EFS, in beta). It runs on Claude Platform with an internal organization for employees and a separate organization that serves customers. It sells two products built on Claude. One is a chat assistant in which customers type prompts and get open-ended replies. The other sorts uploaded receipts into fixed categories, and its users never prompt the model.

**May it apply?** Yes. Outside use of a product built on Claude is not a barrier to applying.

**From which organization?** The company applies from the customer-serving organization and links the internal one after approval. Its admins avoid opening the Verification Portal, Anthropic's application site, from the internal organization in the meantime, since doing so can block the link. Had the company been on Claude Platform on AWS or Claude Models on Google Cloud (Anthropic managed), it would still apply from the customer-serving organization, but it would ask its account team about EFS for the internal one.

**The receipt sorter.** A promptable offering is a product where outside people prompt the model and get open-ended responses. The sorter does not meet that definition, so the EFS application covers it, and setup uses one user profile for the whole application.

**The chat assistant.** This product is a promptable offering, which the application does not cover. Each customer must apply for EFS or for Legacy zero data retention (Legacy ZDR), unless Anthropic lets the company check eligibility itself.